A staffing agency runs two small services against its Claude Enterprise (claude.ai) organization. One is a directory page showing who has access and which invitations exist. The other is an onboarding bot that invites recruiters and removes people who leave. The developer wants the directory unable to alter anything.

Scopes on Enterprise Admin API keys draw that line. A scope is a named permission, and each Admin API request needs the matching one. Member and invite `GET` endpoints need `read:members`, so that scope suits the directory's key. Custom-role endpoints accept `read:members` as well, which lets the page display role details.

The bot calls member and invite `POST` and `DELETE` endpoints, such as `POST /v1/organizations/invites` and `DELETE /v1/organizations/users/{user_id}`, and these need `write:members`. If the bot assigns the `managed` role, whose permissions come from custom roles attached to groups, it needs `write:rbac_groups` too.